Cleaning up an old helpdesk integration, a developer finds that its Model Context Protocol (MCP) server sets `includeContext` to `"allServers"` whenever it asks the client's model for a reply. Nobody remembers why, and she wants to know whether the line is safe to keep.

The parameter belongs to MCP Sampling, where servers request LLM generations through the client. Its values `"thisServer"` and `"allServers"` are deprecated under SEP-2596 and will be removed no later than the Sampling feature itself. Servers SHOULD avoid them, and SHOULD NOT use them unless the client declares the `sampling.context` capability.

The simplest change is to delete the line, because `includeContext` defaults to `"none"` when omitted. Sampling was itself deprecated in protocol version `2026-07-28`, so the integration SHOULD eventually migrate to calling an LLM provider API directly.